Before wiring up hundreds of exhibit captions, a planetarium's developer wants the smallest possible test: submit a single greeting to Claude through the bulk route and confirm that her C# code has the right shape.

The Message Batches API accepts a batch containing just one request. In the Anthropic C# SDK, the call is `client.Messages.Batches.Create`, and it takes a `BatchCreateParams` whose `Requests` list holds the entries:

```csharp
AnthropicClient client = new();

var batch = await client.Messages.Batches.Create(new BatchCreateParams
{
    Requests =
    [
        new()
        {
            CustomID = "req-1",
            Params = new()
            {
                Model = "claude-opus-5-6",
                MaxTokens = 1024,
                Messages = [new UserMessageParam { Content = "Hello" }],
            },
        },
    ],
});
```

`CustomID` labels the request so that its result can be recognized later. `Params` carries the model `claude-opus-5-6`, a `MaxTokens` of 1024 and one user message. The returned `batch` is not the reply. She polls until `batch.ProcessingStatus` is `"ended"` and then reads the answer with `ResultsStreaming`.